**Which errors should I handle when listing spend limits?**

The Claude API's beta List Spend Limits endpoint, `GET /v1/organizations/spend_limits`, has one endpoint-specific error code: `organization_type_not_supported`, returned with HTTP status 400. You find it in the response body at `error.details.error_code`. The general HTTP errors that any Claude API method can return are possible as well.

Two request choices are known to produce a 400 on this endpoint: passing a `scope_type[]` value that doesn't apply to your organization, and passing `workspace_id` from an organization that isn't a Claude Console organization. Requests must also send `spend-limit-reads-2026-09-26` in the `anthropic-beta` header.